**The new capability is declared, yet no job handle arrives**

Marisol builds a client that runs property-valuation tools through the Model Context Protocol (MCP). She added support for results that arrive later by polling, and she declares `io.modelcontextprotocol/tasks` to every server. One server, which negotiates protocol version `2025-11-25`, never hands back anything to poll, and she suspects a bug.

That server is behaving correctly. SEP-2663 (created 2026-04-27, Final) states that the Tasks extension is not defined under `2025-11-25`. Servers MUST NOT treat the `io.modelcontextprotocol/tasks` capability as enabling tasks on that version, and requests proceed as if the client had declared no task capability at all.

To use the extension, Marisol needs a connection on `2026-06-30`. If she stays on `2025-11-25`, the option is the legacy experimental feature, which uses the `tasks.*` capability and the `task` parameter on `CallToolRequest`.